# Questions and answers: who makes the hard call in a multi-model Claude agent?

**What does the Claude API advisor tool do?**
The advisor tool (beta) pairs two models. A cheaper one drives the task and does the legwork, and a more capable one waits on call. The driver consults it when it cannot finish a task with confidence, so a rate like Opus's is paid only on turns that need that level of intelligence.

**Who decides that a case is hard?**
When the tool is simply made available, the driver does. That is the pattern's main pitfall, because a driver may rule on a borderline case without asking.

**Has that been observed?**
Yes. The Claude Cookbook cost optimization guide (August 9, 2026) gave an Opus advisor to a Sonnet driver at low effort and to a Haiku driver on ten insurance claims. Consulted claims came back correct. The wrong answers were borderline escalation cases that the drivers had decided alone.

**How does task decomposition differ?**
Decomposition fixes the division of labor in advance by assigning each piece of the task to a model. In the same guide's example, five Haiku subagents each collect one kind of fact: loss details, policy and exclusions, claim history, the fraud record, and the payout. A single Sonnet call takes their findings, checks them against a rule card and outputs a recommended action.

**What is the rule card?**
It is a condensed version of the underwriting manual, holding the decision rules that the Sonnet call needs in view without the full document.

**Where does the judgment sit in each pattern?**
With the advisor tool, the stronger model sees a case only if it is consulted. In the decomposition example, the Sonnet call makes the final recommendation as a fixed step.